**We may move our Claude workload from the Claude API to Microsoft Foundry or Google Cloud. Will structured outputs still be there, and are they stable?**

Yes on both counts. Structured outputs, which make Claude's responses follow a schema so code can parse them, have stable status on each of these platforms:

- Claude API
- Amazon Bedrock
- Amazon Bedrock (bedrock-runtime)
- Claude Platform on AWS
- Claude Models on Google Cloud (Anthropic managed)
- Claude Models on Google Cloud (Google managed)
- Microsoft Foundry

For Google Cloud, that covers the Anthropic managed offering as well as the Google managed one, so either choice keeps the feature. Model support is a separate question from platform support, so also confirm that your model is one that supports structured outputs.